The Research Desk is an SEC agents workshop in Anthropic's GitHub repository anthropics/cwc-workshops, in the `research-desk` directory. It is a hands-on exercise for Claude Managed Agents in which participants build an equity research desk. The desk reads SEC filings with the `edgartools` Python package and sits behind a self-hosted web console. Its README labels it workshop sample code that is not maintained and does not accept contributions.